# Changing the span size cap from SDK configuration

To let OpenTelemetry spans from the Anthropic SDK carry more or less prompt and response content under Full content mode, change the limit in the SDK's configuration. Go uses an option function, C# uses a capitalized name, and TypeScript, Java and PHP share a camel-case name. The base form of the setting is `traces.max_content_bytes`.

| SDK language | Name |
|---|---|
| Go | `option.WithOpenTelemetryTracesMaxContentBytes()` |
| C# | `Traces.MaxContentBytes` |
| TypeScript | `traces.maxContentBytes` |
| Java | `traces.maxContentBytes` |
| PHP | `traces.maxContentBytes` |